Variants in the worklist of the single-agent-loop-kit `PLAN.md` template, from Anthropic, are the numbered versions (`<vN>`) tied to each change. Three rules govern them. Each variant is compared with the last one that was kept. A reverted variant keeps its number and is skipped. Numbers follow the order in which changes are made, so the variant field on a worklist line stays blank until that change starts:

```markdown
- [ ] 2. `<change>` · variant: · compared with: · result:
```